A museum's exhibit-guide kiosk shows Claude's text as it arrives. When Claude declines, the team's home-made TypeScript code opens a second connection to another model and stitches the two outputs together.

Client-side fallback, in beta, makes that stitching unnecessary. The TypeScript SDK's `betaRefusalFallbackMiddleware()` handles Create a Message calls in the beta namespace, retries on `stop_reason: "refusal"`, and adds the fallback model's events to the stream that the kiosk already has open. The kiosk's event handler should expect three things. `message_start` appears only once, however many models take part. Each handover from one model to the next is marked by a `fallback` block. The final `message_delta` carries `usage.iterations`. The middleware in the Python, C#, Go, Java, PHP and Ruby SDKs shapes the stream the same way.